**Q: Got `schema_enforcement_failed` back as the `stop_reason`. I thought sending a schema made mismatches impossible?**

That depends on the model. With Claude Opus 5 (`claude-opus-5`), a finished reply follows the JSON schema that you send in the `output_config` parameter, which is the Claude API's structured outputs feature. On models later than Claude 5.5, the reply might not follow the schema.

The `stop_reason` field in the response tells you why Claude stopped, and `schema_enforcement_failed` means that Claude's reply didn't follow your schema. Try the request again once, or have a person handle it. Your app should use the JSON when `stop_reason` is `end_turn`, which means that Claude finished the reply.